**The `[verify]` tags and `[review]` flags clutter my drafts. They're just formatting, so the commercial-legal customize skill will switch them off without fuss, right?**

No, the skill treats them as guardrails. If you ask `/commercial-legal:customize` to turn one off, for instance by dropping the `[review]` flag, skipping the privilege header or removing `[verify]` tags, Claude is instructed to explain what that guardrail protects against and to confirm you understand the trade-off. The skill, from Anthropic's claude-for-legal repository, takes a firmer line on three items: the `[review]` flag, source attribution tags, and `[verify]` tags on cited statutes. It calls these "load-bearing" and says they should not be removed.